When the goal is a deliverable, for example a file, a deck or a spreadsheet, the job goes to Claude Cowork. So does work with several steps, work that spans more than one file, file type or app, and work that reads as a task rather than a question. Questions, explanations, brainstorms and gut checks that fit in a few exchanges stay in Claude chat. This is the rule of thumb offered by Austin Lau of Anthropic.